**The advisor tool in Claude, as Delight.ai's engineers describe it**

Delight.ai builds customer support AI agents on Sendbird's messaging, voice, and video infrastructure, and it runs a multi-model architecture in which each task goes to whichever model performs best on the team's internal test set. When Anthropic interviewed Clara Park, a software engineer on Sendbird's AI/ML team, it asked whether the Claude Platform had recently shipped anything that impressed her. She picked the advisor tool, which she said had launched the month before.

In Park's account, the tool divides labor between two models. A faster, cheaper model carries a task from beginning to end. If it reaches something too complex to work out alone, it stops, consults Opus, receives either a plan or a correction, and then continues. Opus is brought in only at the difficult points and does not take part in every response. Park referred to the advisor simply as Opus, without giving a version number.

Her team had been attempting to build this arrangement on its own. Park's reasoning had two halves: light tasks do not call for Opus on each turn, yet genuinely complex queries need its reasoning power. The missing piece was a system able to distinguish the two cases automatically. "It solves the exact problem we were going after," she said.

The advisor tool came up just before Park turned to Delight.ai's plans. She listed three directions for the company's agents: Zero-Touch Improvement, in which fixes happen without a human in the loop and which she ranked as the biggest; voice; and memory of returning customers.